# Decision guide: which metrics to feature when Claude charts your program data

Claude can turn a nonprofit's spreadsheet of program statistics into Excel dashboards and PowerPoint presentations. One dataset holds several stories, and each stakeholder group looks for a different one. Settle on a primary audience before you finalize the visualizations, then give the most weight to the metrics that match that group's priorities.

| Primary audience | What to emphasize |
|---|---|
| Board members | Financial health and risk indicators |
| Major donors | Impact narratives and return on investment |
| Grant officers | Evaluation data and sustainability metrics |
| Staff and volunteers | Program performance and participant feedback |

**Using the table**

- If the charts go into a board meeting, lead with the state of the finances and the signs of risk.
- If a major donor will see them, tell the story of what the programs changed and what the giving returned.
- If a grant officer is the reader, put evaluation results first and pair them with measures of sustainability.
- If the viewers are the people who run the programs, show how each program performed and what participants said about it.

**Telling Claude about the audience**

Context about who will read the charts shapes both their complexity and their emphasis, so supply it along with the XLSX or CSV data file. State the audience in the prompt, or click the (+) button in the chat bar to add a file of audience notes. It also helps to list the decisions that the visualizations will inform.

For example: "These slides are for a grant officer. Emphasize our evaluation data and sustainability metrics."